**I commented `@claude steward unmute` and PR Steward is still quiet about its progress. Bug?**

Check your personal switch first. Under **PR Steward** in **Settings > Code** on claude.ai there is a switch named **Mute Steward's progress comments**. If it was on when PR Steward started on the GitHub pull request, PR Steward stays muted after you comment `@claude steward unmute`.

Muted means that PR Steward keeps working but skips most comments that only report progress. It still replies in review threads, answers questions, and comments when something needs your attention.

PR Steward reads your settings when it starts on a pull request, so turning the switch off applies to later starts.